**Finding out what a new agent needs**

A developer building a dependency-update agent cannot list every host it will contact. Opening the whole network and reading logs afterwards seems a poor method.

The openshell-policy reference in anthropics/claude-quickstarts, for Claude Managed Agents sessions in NVIDIA OpenShell sandboxes, has a phase for this called Discover. It answers the question "what does this agent need?" and takes place in staging.

During Discover, proposals are on, so the agent can ask for network rules. The reviewer service `grow` decides each proposal. Afterwards, `promote` and `shrink` turn what the sessions actually used into a diff of the profile's `policy.yaml`, where the profile is the setup that a session runs under. The developer, or another person, reads that diff and merges it. The agent's starting policy therefore comes from observed use, with a person approving the change.